"Which key do I put in this thing?" asks a junior developer at a container port operator, who has half a cURL command written to check how much of their Claude allowance each crane scheduler has used. The company is on Claude Enterprise.

The call goes to the Spend Limits API, which authenticates with an Enterprise Admin API key. The organization's primary owner creates that key in claude.ai and selects its scopes at that point, so the developer's first step is a request to the primary owner that names the scope needed. A read such as `GET /v1/organizations/spend_limits/effective` needs `read:spend_limits`; `POST` and `DELETE` calls need `write:spend_limits`.

With the key in hand, the cURL request carries two headers: the key itself in `x-api-key`, and the `anthropic-version` header next to it. The API is limited to Claude Enterprise and does not serve Claude Console organizations.